Anthropic's pitch-deck skill, in the financial-services GitHub repository, covers how rates and multiples are typically rounded on slides. CAGR (compound annual growth rate) goes to a whole percent or to 0.5%, so 16.4% becomes 16% or 16.5%. Market share goes to the nearest 5% or matches the original data, with 21.4% shown as 20%. Multiples keep one decimal, turning 9.69 into 9.7x. These conventions are adjustable to magnitude and template style, under the principle that rounding should not materially change the figure and smaller values need finer precision.